`primaryEmail` is the Google Workspace attribute recommended for both SCIM provisioning and SAML single sign-on with Claude, and it is the most reliable source of a person's email. The alternatives are email aliases, which are sometimes mapped by mistake in SCIM, custom schema fields, which can be blank for some people, and addresses derived from an organization unit. On Claude Enterprise plans and Console organizations using SCIM provisioning, the most common email mismatch is SCIM sending an alias while SAML sends the primary email, or the reverse.